**How much can Claude's Token counting endpoint tell me about an image before the real call?**

It can tell you whether an embedded image would be resized. The endpoint honors the `transformations` field, so send the same block you'd send to the Messages API:

```json
{
  "type": "image",
  "source": { "type": "base64", "media_type": "image/png", "data": "..." },
  "transformations": { "oversized_image": "error" }
}
```

If the image needs resizing, counting rejects it exactly as Messages would, and no inference runs.

Two things fall outside its reach. URL and file ID images are rejected by counting, which doesn't fetch them. A successful count is also just a token estimate from the image's dimensions, made without fully processing it, so the Messages API can still reject that image under its request limits.